`deniedPluginMcpServers` is a setting for third-party (3P) deployments of Claude Desktop, added in v2.16120.0 (2026-09-29). It holds URL patterns for remote MCP servers that plugins may not connect in Cowork, Chat and Code sessions. In Code sessions it also blocks matching servers that come from Claude Code's configuration files. A server that matches stays blocked even when `allowedPluginMcpServers` admits it. Leaving the setting unset or empty blocks no servers.